`limit` is an optional numeric query parameter of the Claude API's beta List Workspaces For Service Account endpoint. It sets the number of results per page when listing the workspaces that a service account is a member of. The default is 20, the minimum is 1 and the maximum is 100. This request asks for the largest page size:

```
GET /v1/organizations/service_accounts/{service_account_id}/workspaces?limit=100
```

With `limit=1`, the first page may still hold up to 2 entries.